To get a picture or a file from your phone or browser into a Claude Code session running on your computer, attach it in the Claude app or at claude.ai/code, captioned or not. Files that aren't photos are saved onto your machine by Claude Code, which hands them to Claude as `@` file references. Photos reach Claude directly inside the message you sent. This works when the device is connected to the local session through Remote Control.